**How to nest Claude calls under your own span and group a conversation (Anthropic Python SDK)**

These steps use the OpenTelemetry tracing built into the Anthropic Python SDK, which is in beta. They assume that your application has already set an OpenTelemetry tracer provider.

```python
tracer = trace.get_tracer("otel-cookbook")

content_client = anthropic.Anthropic(open_telemetry={"traces": {"content_mode": "content"}})
conversation = content_client.with_options(
    open_telemetry={**content_client.open_telemetry, "conversation_id": "conv_sky_0001"}
)

with tracer.start_as_current_span("answer_question"):
    reply = conversation.messages.create(
        model="claude-sonnet-5-5",
        max_tokens=200,
        system="Answer in one short sentence.",
        messages=[{"role": "user", "content": "Why is the sky blue?"}],
    )
```

1. Turn on content recording if you need it. Setting `content_mode` to `content` adds `gen_ai.system_instructions`, `gen_ai.input.messages` and `gen_ai.output.messages` to this client's spans. The environment variable `ANTHROPIC_OPEN_TELEMETRY_TRACES_CONTENT_MODE=content` does the same for every client. Prompts and responses often hold user data, and after export your backend's retention policy governs them, not Anthropic's. Production should stay on `metadata_only` unless your data-handling policy covers exporting prompts.

2. Tag the conversation. The `conversation_id` value lands in the span attribute `gen_ai.conversation.id`. Reuse one ID for every request in a multi-turn conversation so that the backend can group them. Keep user data out of the ID, since it is exported even in `metadata_only` mode.

3. Spread the existing settings. `with_options()` replaces the entire `open_telemetry` option and does not merge it, which is why the code unpacks `**content_client.open_telemetry` before adding the new key.

4. Wrap the call. Inside `tracer.start_as_current_span("answer_question")`, the SDK's `anthropic.messages.create` span becomes a child of your span. In production the outer span is a request handler or a background job. It shows the status UNSET when your code sets none, and backends treat UNSET as success.